A penetration-testing report writer sends everything to Claude Opus 5.5, yet its finance lead finds charges and usage for Claude Opus 5. Nobody remembers calling that model directly.

The explanation is server-side fallback, the beta Messages API feature that retries a refused request on another model. The tool lists `claude-opus-5` in `fallbacks`, so one request can hold more than one attempt. Accounting is per attempt: each one is billed at its own model's prices and counts against its own model's rate limits. The Claude Opus 5 attempt is therefore priced and limited as Claude Opus 5, not as the model first requested.

To attribute spending, read `usage.iterations` in the response. Each entry names its `model` and gives its `input_tokens` and `output_tokens`. An entry of type `fallback_message` means that a fallback model ran.